`cold-start-interview` is the professor's one-time clinic setup in Legal Clinic, a plugin in the Claude marketplace. It covers practice areas, jurisdiction, supervision style and the upload of a handbook or rules. Three supervision styles are listed: formal review queue, configurable flags and lighter-touch. The skill writes a file named `CLAUDE.md`.